Inputs × configs × baseline cost per task gives the expected bill for a small Claude API cost eval; 25 requests across 4 configurations, for instance, come to 100 times the baseline cost per task. That spend is real and is approved before anything runs. It pays for a loop that invokes one script per configuration, saving each output and its `response.usage` and reporting pass rate with cost per task. That script is the eval's runner.